`IMeetingEncryptionController` reports end-to-end (E2E) encryption status in the Zoom Meeting SDK, and its getter is named `GetInMeetingEncryptionController()`. The Zoom plugin's singleton hierarchy guide lists it as cross-platform, together with three other utilities. `IMeetingReminderController` (`GetMeetingReminderController()`) covers meeting reminders and notifications. `IMeetingConfiguration` (`GetMeetingConfiguration()`) covers meeting behavior configuration. `IListFactory` (`GetListFactory()`) is a factory for creating SDK list objects.